`CMA_STORE__MIGRATE_GRANT_TO`, or `store.migrate_grant_to` in the settings file, matters when the `migrate` command of self-hosted Claude Managed Agents runs under one database role and the servers run under another. Its value is the servers' role, and every migration grants that role the privileges it needs. The setting has no default and applies only with `store.backend: postgres`. Kubernetes installs use the Helm chart's `migrate.grantTo` value instead.

```yaml
store:
  backend: postgres
  migrate_grant_to: cma_server
```